Zoom RTMS (Realtime Media Streams) uses a WebSocket-based protocol with open standards and works without participant bots. As the `zoom-rtms` skill in the partner-built Zoom plugin for Claude explains, no meeting bot is required to capture the media plane. An app does not have automated clients join meetings; it collects the media data directly from Zoom's infrastructure.